Two limits bind Anthropic, PBC in how it uses work contributed to Claude for Legal: no use contrary to the public benefit, and no use inconsistent with the bylaws that were in effect when the Contribution was made. Anthropic accepts these limits in return for the Contributor agreeing to terms that cover both current and future submissions. The exchange is written into the project's Individual Contributor License Agreement v2.2.